At a farming cooperative, a manager wants three things from one tool: to let colleagues and an outside seed supplier see the same reference material, to learn when something changes at the fields the cooperative works, and to let one AI agent pass a task to another. Emem, a Claude marketplace plugin that its listing calls signed-in memory for AI agents grounded in the physical world, names all three. The listing says users can "Share sources with your organisation and partners, watch places for change, and hand work between agents." For the manager, colleagues are the organisation, the supplier is a partner, the fields are places to watch, and the handover is work passed between agents.